**Opening a link from a website framed by an MCP App**

To get a link opened from a site that your MCP App loads in an `<iframe>` in Claude, let the surrounding view do it. The site can't create pop-ups or new tabs, because it is a third-party frame under the view's sandbox, so `window.open()` and links with `target="_blank"` don't open. Have the site post a message to the view. In the view's script, check the message's `event.origin` first, and only after that check send the `ui/open-link` request.